After a Claude Code launch, a few colleagues posting threads and screenshots in `#claude-code` can do more for adoption than the announcement did. An admin can build on that by privately messaging the two or three most active posters and offering a light, semi-official role. They would carry on posting as before and in return receive first access to new features, a direct line to the Anthropic team, and a short playbook. The draft text for this invitation is the champion recruitment DM in the Claude Code communications kit from Anthropic.